A roster entry in the `multiagent` block of a Claude Managed Agents (beta) coordinator is only a reference to an agent that the coordinator may delegate to. The referenced worker runs on the `model`, `system` and `tools` from its own configuration. Billing follows the same rule: the worker's tokens are charged at the rates of the worker's own model.